A marketing lead at a mobile game studio spends her mornings in an AI chat drafting ideas, then switches to a separate messaging dashboard to turn them into campaigns. She would like to describe what she wants in ordinary sentences and have the work happen in her studio's Pushwoosh project.

Pushwoosh ManyMoney is a plugin listed in the Claude marketplace for this kind of work. It connects an AI client to a user's Pushwoosh project, and its listing says the user can then plan, build, launch and analyze cross-channel messaging with natural-language prompts. The listing summarizes the scope as building segments, presets and customer journeys, diagnosing delivery, and analyzing campaign performance, all from the AI client. She can start from the "Add to Claude" link on the plugin's marketplace page.